Priya is rolling out Claude Desktop on third-party (3P) to an accounting department. She wants two models available, a moderate starting point for everyone, an upper limit on effort, and no carry-over of yesterday's choices into today's work. One configuration covers all four goals:

```json
{
  "inferenceModels": [
    { "name": "claude-sonnet-5", "maxEffort": "high" },
    { "name": "claude-opus-5", "maxEffort": "high" }
  ],
  "defaultModelEffort": "medium",
  "alwaysStartWithDefaultModel": true
}
```

The `inferenceModels` list puts Claude Sonnet 5 and Claude Opus 5 in the model picker, and Claude Sonnet 5 is the default because it comes first. Each entry's `maxEffort` caps that model at high effort. `defaultModelEffort` starts the default model at medium, and `alwaysStartWithDefaultModel` makes each new conversation and session begin from those defaults. Priya should write the exact IDs that her provider expects; Amazon Bedrock, for example, uses IDs such as `us.anthropic.claude-sonnet-5`.